Someone who wants Claude to carry out finance checks on an attached file, such as comparing supplier bills with a contract, can find recipes for that work packaged as skills on the Claude marketplace. The same skills also operate on live books, on the condition that the Orla plugin is connected. The plugin that bundles these finance recipes is called Orla Finance Ai Recipes.